**Am I right that Jaz Accounting can create and edit contacts, and not only look them up?**

Yes. Among the tools in the Jaz Accounting plugin's Claude marketplace listing are `create_contact` and `update_contact`, whose names refer to adding a contact and changing one. Four other contact tools appear with them: `list_contacts`, `search_contacts`, `get_contact` and `get_contact_signals`. Those four are named for listing, searching and getting, so the contact tools cover both lookup and changes. All six belong to a plugin that its listing describes as built for accountants, finance teams and the businesses they serve.